**Q: I heard the retrieval material in Claude Academy's Vertex AI course is only about embeddings. True?**

No, text embeddings are one lesson among several. The "Retrieval Augmented Generation" (RAG) module of the Claude Academy course "Claude with Google Cloud's Vertex AI" covers text chunking strategies before it reaches embeddings. It then has a lesson on the full RAG flow and another on implementing that flow.

Four further topics come after the implementation lesson: BM25 lexical search, a multi-index RAG pipeline, reranking results and contextual retrieval. The module finishes with the "Quiz on Retrieval Augmented Generation".